**Tool design and call count for Claude agents**

*Question:* I was taught to keep tools tiny: one ID in, one record out, small pages. My Claude API agent now makes dozens of lookups on big tasks. Was that advice wrong?

**Answer:** For latency on heavy tasks, tiny tools have a price, since every model call adds its own wait for the first token. Let the tools return more per call. Use bigger pages, or accept several IDs at once, and the same task can finish in fewer model calls. There is a limit in the other direction: larger results mean more input tokens and a context that grows faster. Balance the calls you save against those two costs, and use timings and quality from your eval to pick page and ID-list sizes.